`@anthropic-ai/vertex-sdk`, the Anthropic SDK for Google Vertex, extends Anthropic's main TypeScript SDK, the package named `@anthropic-ai/sdk`. The Vertex library offers access to the Claude API through Google Vertex AI, and because it builds on the main SDK, the README of that main SDK holds further details on usage. That README is on GitHub in the `anthropics/anthropic-sdk-typescript` repository.